**`client.organization.apiKeys` (Anthropic TypeScript SDK)**

`client.organization.apiKeys` offers three methods in the Anthropic TypeScript SDK. `retrieve` takes only a key ID and sends GET /v1/organizations/api_keys/{api_key_id}. `update` takes the ID plus parameters and sends POST to that path. Both return an `APIKey`. `list` sends GET /v1/organizations/api_keys and returns an `APIKeysPage`. No create or delete method is listed for this namespace.

```ts
client.organization.apiKeys.retrieve(apiKeyID)              // -> APIKey
client.organization.apiKeys.update(apiKeyID, { ...params }) // -> APIKey
client.organization.apiKeys.list({ ...params })             // -> APIKeysPage
```